Version 2.17.0 of `ant`, Anthropic's CLI for the Claude API, is the dividing line for where the error message of a failed request is written. From 2.17.0 on, the message goes to stderr. In earlier versions it went to stdout. The request's method, URL and status are written to stderr on both sides of that line, so only the destination of the message depends on the installed version.